**I only want to try `claude-fable-5-2` with a throwaway script. We're on legacy zero data retention with Claude Opus 5.5, but a quick test should go through, yes?**

No. Claude Fable 5.2 requires 30-day data retention, and it isn't available under a legacy zero data retention (Legacy ZDR) arrangement unless Anthropic expressly authorizes it. On the Claude API, every request to the model from such an organization or workspace returns a 400 `invalid_request_error`, your test script's requests included. You have two ways forward before sending anything: enable 30-day retention for a workspace, or contact your Anthropic account team. Settle this ahead of the model ID change, because Claude Opus 5.5 running fine under Legacy ZDR tells you nothing about Claude Fable 5.2.